**Q: I sent out a few Claude Tag setup links so teammates could enter service credentials, and I've lost track of them. Where can I see which ones nobody has used?**

An unused link is listed in one of two spots, depending on whether the service already has a connector in Claude Tag. Start at **Organization settings > Claude Tag** and select the **Claude's connectors** tab under **Claude's access**.

If the service already has a connector page, open it and look at the **Access from** table, which lists the credentials for that service. The link has its own row reading **Setup link waiting for a teammate**, and the text changes to **Setup link expired** once the link lapses.

If no connector covers the service yet, the link is listed on the **Claude's connectors** tab itself, under **Setup links waiting for a teammate**.